An overloaded, retired or otherwise unavailable primary model can be covered in Claude Code by naming backup models ahead of time. There are two places to name them. For a chain that carries over from one session to the next, use the `fallbackModel` setting. On the command line, pass the models as a comma-separated list to `--fallback-model`, which takes priority over that setting:

```bash
claude --fallback-model sonnet,haiku
```

Order matters, because Claude Code works through the list from the first entry onward when it falls back automatically.